**How often does Claude Code's Code Review find something, and how much of it is noise? I've been burned by chatty review bots.**

Anthropic published figures in March 2026 from months of running Code Review on its own pull requests (PRs). On large PRs, defined as over 1,000 lines changed, 84% got findings, averaging 7.5 issues. On small PRs under 50 lines, 31% got findings, averaging 0.5 issues. On the noise question, Anthropic reported that its engineers largely agreed with what the tool surfaced: less than 1% of findings were marked incorrect. All of these numbers come from Anthropic's internal use.